**Company-issued cert on an internal MCP server, Claude Enterprise tunnel. `include_system_cas` or `ca_file`?**

Ask where the proxy finds the certificate authority (CA). For an `https://` route:

- **Public CA, or a CA that you added to the proxy's image:** set `upstream.tls.include_system_cas` to `true`.
- **Any other private CA:** set `upstream.tls.ca_file` to a bundle that holds this CA, mounted in the proxy's container.

A company CA therefore takes `include_system_cas` only when it was added to the image; otherwise use `ca_file`. All routes share these proxy settings, so keep any CA that's already in the bundle when you add yours. Make the change under `gateway.config` in chart values, or in `config/mcp-proxy.yaml` on Docker Compose.